Changing the managed plist, the Windows policy registry, or the Linux managed-settings file while Claude Desktop was open once produced no request to restart; only changes from a customer bootstrap endpoint did. For third-party (3P) deployments, v1.46388.1 (2026-09-04) extended that behavior to these device-managed sources. Users then saw the restart prompt, and the restart became mandatory once the time in `relaunchEnforcementHours` had passed.